# Design note: sign-ins, approvals, and crashes when Claude Desktop browses the web

Claude Desktop v20.10192.0 (2026-12-29) reduced interruptions while Claude worked on websites. Three of the changes below were for third-party (3P) deployments, and one was general.

## Sign-ins that persisted (3P)
In Code sessions on the user's computer, the built-in browser began to keep users signed in to websites after they quit Claude, and it shared those sign-ins with their tasks. The control was Keep cookies: choosing Until quit stopped the behavior. Until quit remained the default in HIPAA-ready organizations.

## One-time codes (3P)
The new setting `builtinBrowserSignInCodesEnabled` was off by default and absent from the Enterprise Admin Console. When it was `true`, Claude could locate a one-time sign-in code in a connected app, such as email, and offer it in the built-in browser. Every code needed the user's approval. The code remained in the chat and in the chat's logs afterward.

## Fewer website prompts (3P)
Skip all approvals is the choice for tasks under which Claude uses tools, edits files, and fetches web pages without asking. Where the Enterprise Admin Console managed Claude Desktop, the release extended it in tasks to Claude in Chrome. Where `autoModeEnabled` was `true` and the model supported Auto mode, Claude stopped asking about most websites.

## Visible crashes (general)
A crashed page in the built-in browser could leave a white tab. After the release, more tabs stated that they had crashed, and Reload recovered typed input in many forms.